Conference interpreters query a terminology assistant mid-speech, and a speaker never waits. The prototype freezes whenever it condenses the day's conversation, because it asks for a summary and blocks until the summary returns.

That is the basic loop of compaction on demand, a beta feature of the Claude API: Claude summarizes the whole conversation while the application waits. The same feature can run in the background. The application sends the summary request, with the `compact-2026-09-04` beta header and the top-level `compaction` parameter, and work continues. When the block arrives, the application swaps it in, first in `messages`, in place of the messages it summarizes.

Background compaction can be combined with keeping recent turns, so the latest term lookups remain word for word. If the assistant also sends thinking blocks back on a model with preserved thinking, specific conditions govern whether that thinking stays valid.